"Our gateway serves several models, so why can't I choose them from the menu?" asks Lucia, a data engineer who runs Claude Code through her organization's LLM gateway, the proxy that sits between Claude Code and the model provider. She wants the gateway's own models listed when she types `/model`.

Gateway model discovery does this. To select the gateway's models from the `/model` picker, Lucia sets `CLAUDE_CODE_ENABLE_GATEWAY_MODEL_DISCOVERY=1` in her shell. To save the variable instead, she adds it to the `env` block of `~/.claude/settings.json`:

```json
{
  "env": {
    "CLAUDE_CODE_ENABLE_GATEWAY_MODEL_DISCOVERY": "1"
  }
}
```

Claude Code then asks the gateway for its model list at startup. It adds the IDs containing `claude` or `anthropic` to the picker, unless a `modelPicker` lineup replaces the built-in options.